**What the marketplace listing is used for**

`GET /v1/organizations/plugin_marketplaces`, part of the Plugins API for Claude Enterprise organizations, is how you look up a plugin marketplace's ID. With that ID you can filter the plugin list down to one marketplace or upload a plugin into it. The lookup works before the marketplace holds any plugin. One entry behaves differently: the library marketplace is absent from the list until something has first been created in it, whether that happened in claude.ai or through the Plugins API.